**Session spans that your code didn't trigger**

A message sent in the Claude Console, or a session started by a scheduled deployment, produces an OpenTelemetry span even though the platform sent the request on the user's behalf. Such a span begins a new trace each time. It follows the same rule as any other authenticated request to an endpoint of the Sessions API, for which the Claude API emits a span named `anthropic.sessions.<method>`.